"While we're in here, should we bump the chart too?" asks a developer at a fitness tracker company, with the old signing keys just deleted from the cluster.

The answer is no. In a Claude Enterprise MCP tunnel's replacement of a setup-created certificate authority (CA), rerunning setup on Helm is an upgrade at the recorded chart version and digest, with no further edit:

```bash
helm upgrade mcp-tunnel \
  oci://us-docker.pkg.dev/anthropic-public-registry/charts/tunnel:<chart-version>@<chart-digest> \
  -n mcp-tunnel \
  -f values.yaml &&
  kubectl -n mcp-tunnel rollout status deployment/mcp-tunnel &&
  kubectl -n mcp-tunnel get pods -l app.kubernetes.io/component=gateway
```

The developer fills `<chart-version>` and `<chart-digest>` from the team's records, or uses a recovered digest. The chained commands show the rollout status and then list the gateway pods. Teams on Argo CD start a manual sync in place of `helm upgrade`. If setup fails, the error has to be corrected and setup run again before the next step.